Kenji administers developer machines where skills come from several places: personal settings, repositories, and plugins. He wants to stop one plugin's deploy skill from running shell commands on load while leaving the project's PR summary skill alone. Guessing from the command text keeps misfiring.

Claude Code's `PreSkillShellCommand` hook (v2.1.332 or later) runs before injected commands, the shell commands a skill or command runs while loading, and its input identifies the origin. `command_name` holds the name of the loading skill or command, such as `pr-summary`, or `my-plugin:deploy` for a plugin's skill. `command_source` says where it comes from, such as `userSettings`, `projectSettings`, `policySettings`, `plugin`, or `builtin`.

Kenji's script can exit 2 when `command_source` is `plugin` and `command_name` is `my-plugin:deploy`, which blocks the command. He defines the hook in a settings file, such as managed settings.